With certain target models, `/claude-api migrate` adds code that retries refused Claude API requests. This `claude-api` Agent Skill subcommand uses one of three mechanisms: server-side fallback (typically `fallbacks: "default"`), the SDK middleware, or a fallback credit. The fallback setup applies to these targets:

* Claude Fable 5.2, Claude Fable 5.1 and Claude Fable 5
* Claude Opus 5.6, Claude Opus 5.5 and Claude Opus 5
* Claude Sonnet 5.6 and Claude Sonnet 5.5